Before approving a container for the team, Yusuf, a platform engineer, asks his usual questions: Is the base pinned? Do install hooks execute? Does it run as root? Will orphaned child processes pile up?

The MCP Inspector (v2) Docker image answers each one. Its base is `node:22-slim`, pinned by digest. Dependency install scripts never run. `tini` runs as PID 1 and reaps the processes that stdio servers leave behind. The Inspector itself runs as the non-root `node` user, which can write only to its home directory, while the installed package remains owned by `root`. Yusuf still has to publish ports carefully: a bare `-p 6274:6274` exposes the backend on every host interface, so he should use `-p 127.0.0.1:6274:6274`.